When an agent's context window is cleared, the developer can rely on compaction, where the harness compacts the context so that work continues, or can let Claude begin with a brand new window. The second route is worth considering because Claude's latest models are extremely effective at working out the current state from the local filesystem. They also use git especially well to follow state from one session to the next. Anthropic's guidance for current models, including Claude 4.6 and later, presents starting fresh as the better option in some cases, not all.